**`oauth_scope` on a Claude API federation rule**

The `oauth_scope` field is a required string on a Claude API federation rule that lists, separated by spaces, the OAuth scopes granted on the token the rule mints. A caller using an OAuth token can set it to `workspace:developer` or `workspace:inference` and can manage rules that have those scopes. Other scopes, such as `org:admin`, may need a Console session.

```json
"oauth_scope": "workspace:developer"
```